**`input_tokens` and `original_input_tokens` in a Python token count**

`input_tokens` and `context_management.original_input_tokens` are two fields on the response of `client.beta.messages.count_tokens` in the Anthropic Python SDK. The first gives the current count, and the second gives the original count. To read them with threshold compaction, the beta Claude API feature that summarizes older context at a token threshold, pass the `compact-2026-01-12` beta and the `compact_20260112` edit. The call applies existing `compaction` blocks and creates none.

```python
result = client.beta.messages.count_tokens(
    betas=["compact-2026-01-12"],
    model="claude-opus-5-6",
    messages=messages,
    context_management={"edits": [{"type": "compact_20260112"}]},
)
print(result.input_tokens)
print(result.context_management.original_input_tokens)
```